**How the refresher decides an answer was "lost"**

*New here. The Linked billing Python sample keeps a `lost` variable. What sets it?*

"Lost" means the token refresh might have taken effect without your getting a usable answer. In this sample (Claude Platform OAuth, beta), the first request is lost in two cases. One is an `httpx2.TransportError` other than `httpx2.ConnectError` or `httpx2.ConnectTimeout`. The other is a status of 500 or above that isn't a refusal:

```python
def is_lost(response: httpx2.Response) -> bool:
    if response.status_code < 500:
        return False
    refused = (
        response.status_code == 503
        and error_body(response).get("type") == "error"
        and "retry-after" in response.headers
    )
    return not refused
```

Here `error_body()` returns the parsed JSON body as a dict. A `503` needs both marks, top-level `"type": "error"` and a `retry-after` header, to count as a refusal. With either missing it is lost. Statuses below 500 never are.